**Checking a cluster's readiness for sandboxes**

Does the cluster's network plugin, its CNI, enforce NetworkPolicy? Do some nodes run gVisor? Unless the cluster is EKS, is there a RuntimeClass naming those gVisor nodes? Each answer has to be yes before you install the Kubernetes sandbox recipe's Helm chart from anthropics/anthropic-cli. That chart, `cma-sandboxes`, installs NetworkPolicies, but it does not supply the CNI, the gVisor nodes or the RuntimeClass.